**Was it my code that said no?**

Dev builds tooling for a game studio and runs four Claude Code mods at once. His settings overrides stopped applying, and he wants to know whether his own code is to blame before he messages three other authors.

The Claude Code debug log answers this. A mod's `settings.read` hook, which answers requests for settings, can refuse a request by returning `{ deny: reason }`. When such a hook refuses Claude Code's request, the log line carries that hook's reason:

```text
settings.read: refused to the engine (engine: $.settings.read: <reason>); the settings' own values stand
```

Dev copies the reason out of the parentheses and searches his mod's code for it. A match means his own hook refused the request. If his code doesn't contain the reason, he turns off his other mods one at a time to find the one that refused.